Kenji has just become the only marketer at a meal-kit startup that advertises on Reddit, Pinterest and Instagram. He has a loose question about how the company's paid ads are doing and does not know which specialized check fits it.

In the PaidSync plugin from the Claude marketplace, the skill named `paidsync` is the place to begin. Its description opens with "Start here," and it applies to any question about the user's own paid ads or ad accounts. The platforms it names include Google Ads, Meta (Facebook and Instagram), LinkedIn, TikTok, Microsoft Advertising, Snapchat, Reddit, Pinterest and X. All three of Kenji's channels appear there, with Instagram falling under Meta. This start-here guide is one of the plugin's eleven skills, alongside narrower ones such as `budget-pacing` and `campaign-check`.